The row status below appears in Claude Code's agent view, the research-preview screen for background sessions:

```
possibly low memory — free some up and retry
```

It was added in v2.1.199. A background session showed it when its process exited before it finished starting on a low-memory host. Earlier versions displayed only the bare exit reason in that situation.